Tomás writes novels and keeps Claude Desktop open most of the day. A friend gave him a tiny handheld device kit, and he asks what he will actually have once setup finishes and whether it will connect to the app he already uses.

The kit is the Code-with-Claude Makers Cardputer kit, built on the M5Stack Cardputer-Adv, and Anthropic's cwc-makers plugin for Claude Code onboards it. The onboarding ends with a working pocket computer that pairs with Claude Desktop over BLE (Bluetooth Low Energy).

To get there, Tomás plugs the Cardputer-Adv in over USB-C and types `/maker-setup` in Claude Code. Claude flashes UIFlow 2.0 firmware, installs the Claude Buddy + Hello + Snake app bundle, and guides him through the download-mode button press before handing him the working device.